Copying text tab by tab from Claude Docs is how a theater company's stage manager currently prepares printed running orders, and a developer wants to automate it. The Claude Compliance API, available to Claude Enterprise organizations, can download a document's current text; this capability is in beta.

Find the document through List code artifacts, where its `artifact_type` is `claude_docs`, then request:

```
GET /v1/compliance/apps/code/artifacts/{artifact_id}/content?multi_file_format=zip
```

The response is a ZIP archive containing one Word (.docx) file for each tab that holds text, so the script unzips it and sends the files to print.

Three things are left out of the archive: comments, uploaded files, and edit history. A director's margin comments or an uploaded lighting plot won't appear in the Word files, and the download reflects only the text as it currently stands.